**Q: What do I actually type to get Claude to organize my desktop?**

A short request is enough. After you start a new task in Claude Desktop and grant access to your desktop, you can send this:

```
Please help organize my desktop. Evaluate all of the scattered files and organize based on the contents inside of them.
```

The second sentence asks Claude to look at what each file contains and use that to decide where it belongs. You can add to the prompt, for example by naming a folder Claude shouldn't touch or file types you consider junk. Keep the Claude Desktop app open, because Claude reaches your files through it.